Building a comprehensive market view means combining information from earnings calls, SEC filings and research reports, and Claude can help with that synthesis. An analyst can also ask for sector trends, a competitive analysis or a comparison of companies, compiled using data from integrated sources. These tasks form the market research use case of Claude for Financial Services.